**Three choices made per request**

At scale the most capable model may cost too much, while the cheapest may miss the quality bar. Claude Platform answers this by leaving three decisions open on every request: which model, what effort level, and which architecture. Together they position a workload almost anywhere on what is called the cost-to-intelligence frontier. Lowering spend at unchanged quality is the job of "free win" levers, which carry a workload toward the frontier. Giving up intelligence to save money, or paying more to gain it, belongs to "tradeoff" levers, the only ones that travel along it.